An engineer leaving a bookkeeping-software company is writing handover notes. She once baked the corporate forward proxy's certificate authority (CA) into the container images that connect Claude to internal tools, and her successor needs to know when that work comes around again and how much of it to redo.

For MCP tunnels in Claude Enterprise, the part to repeat is small: only the five steps that add the forward proxy's CA to the tunnel stack's images, with digest pinning included. Three occasions call for them:

- **Ahead of every upgrade**, building on the new release, since pinned digests survive an upgrade.
- **Ahead of a change to the forward proxy's CA**, with old and new certificates in `forward-proxy-ca.crt`, then applying the change.
- **Once the CA has changed**, building, pinning, and applying with the new certificate only.